Printing what a session holds and then keeping a local copy of one file is a short Python job in Claude Managed Agents (beta). List with the session ID and the required beta header, loop over the result, and pass an ID to the download call:

```python
files = client.beta.files.list(scope_id="sesn_abc123", betas=["managed-agents-2026-04-01"])
for file in files:
    print(file.id, file.filename)

content = client.files.download(files.data[0].id)
content.write_to_file("output.txt")
```

The first listed file ends up on disk as `output.txt`. Fetching is done by `client.files.download()`, and saving by `write_to_file()` on the object it returns.